**I'm building something that drives a desktop from screenshots, and I also want task budgets and the advisor tool. Were those ready on Claude Opus 4.8 from day one, and how large can my images be?**

All three were ready at launch. On May 28, 2026, the day Claude Opus 4.8 came out on the Claude Platform, computer use, task budgets, and the advisor tool each gained support for the model.

For screenshots, Claude Opus 4.8 supported high-resolution image input up to 2,576 pixels on the long edge. A 2,560-pixel-wide landscape capture fit within that limit. The figure was the same as on Claude Opus 4.7, so the upgrade brought no change in image resolution.